Both `ListWorkspaces` and `CallWithBearerToken` take `"Resource": "*"` in IAM policies for Claude Platform on AWS. The first is account-scoped, so naming a workspace ARN on it has no effect. The second is a route-less action at the authentication layer that does not bind to a workspace ARN, and it is required when the principal uses an API key. They can share one Allow statement:

```json
{
  "Effect": "Allow",
  "Action": [
    "aws-external-anthropic:ListWorkspaces",
    "aws-external-anthropic:CallWithBearerToken",
    "sts:TagGetWebIdentityToken"
  ],
  "Resource": "*"
}
```